Create Workspace on Claude Platform on AWS is called at the regional `aws-external-anthropic` host, and the request is signed with AWS SigV4. In curl, `--aws-sigv4` and `--user` handle the signing with the AWS access key pair. Four headers accompany this beta endpoint's request: the content type, the API version, the AWS session token and the workspace ID.

```bash
curl https://aws-external-anthropic.$AWS_REGION.api.aws/v1/organizations/workspaces \
    -H 'Content-Type: application/json' \
    -H 'anthropic-version: 2026-10-21' \
    --aws-sigv4 "aws:amz:$AWS_REGION:aws-external-anthropic" \
    --user "$AWS_ACCESS_KEY_ID:$AWS_SECRET_ACCESS_KEY" \
    -H "x-amz-security-token: $AWS_SESSION_TOKEN" \
    -H "anthropic-workspace-id: $ANTHROPIC_AWS_WORKSPACE_ID" \
    -d '{"name": "Workspace Name"}'
```